More than 11 million orders a day, placed with restaurants, grocery stores and shops across about 65 countries, pass through the local brands of one company, according to a Claude customer case study. That company is Delivery Hero, which has been bringing local delivery leaders into a global group since its founding in 2011. In the case study's listing, the industry is software, the company size is large, the location is EMEA and the partner is Google, and the product featured is the Claude Platform.